**After approving a custom tool call in my event loop, do I call the function right there? The Claude Managed Agents session tool runner is also running (Python).**

No. Confirm the call and stop. Executing allowed custom tool calls and sending their results is the job of the runner (`client.beta.sessions.events.tool_runner`).

The confirmation does belong to your loop, because the runner never sends one. Widen the branch that handles paused `agent.tool_use` and `agent.mcp_tool_use` events so that it also catches `agent.custom_tool_use`:

```python
paused = (
    event.type in ("agent.tool_use", "agent.mcp_tool_use", "agent.custom_tool_use")
    and event.evaluated_permission == "ask"
)
```

When `paused` is true, send a `user.tool_confirmation` event with `"allow"` or `"deny"`, and deny if the run is unattended. Stay on the latest SDK, since an older runner can run a call that was denied.